**Is a Claude project's memory sealed off from my other chats?**

*I always believed that whatever Claude remembers in a project stays in that project. Is that right?*

Only partly. Each classic Claude project has its own memory, and Claude doesn't use memory from other projects while you work in it. Chats outside of projects are treated differently. Inside a project, Claude uses the project's memory alongside your memory from chats outside of projects. New memory is saved to the project, and if you have memory turned on, Claude can also reference it in chats outside of projects. To keep a project's memory separate, turn off "Use account memory" under Memory on the project's page. On Team and Enterprise plans, owners control whether memory is available.